**Q: Unfiltered Compliance API Activity Feed ingest is running. What do I verify for Security posture activities?**

Two things. Security posture activities (type `org_security_control_attestation_updated`) already come through an unfiltered read of `GET /v1/compliance/activities`, so the checks are about whether you keep all of them.

1. **Unrecognized values.** Confirm that your handler passes through any `type` or field value it does not know.
2. **Late activities.** Confirm that you catch activities that become queryable late, with a `created_at` already in the past. A collector that asks only for newer activities misses them. The fix is a 4-hour look-back re-read on every run plus a 15-day re-read once a day, deduplicated on each activity's `id`.